**Can an MCP server ask me for input mid-task in Claude Code?**

*I'm building an MCP server, and sometimes it needs extra details from the user halfway through a job. Does Claude Code support that, and can I step in on the answers with a script?*

Yes on both counts. The feature is called MCP elicitation, and Claude Code 2.1.76 (March 14, 2026) added support for it. Elicitation lets an MCP server request structured input in the middle of a task through an interactive dialog, which presents either form fields or a browser URL.

For scripting, the release also brought two new hooks, `Elicitation` and `ElicitationResult`. They let you intercept and override responses before those responses are sent back.